# Worked example: reading `/status` on a pilot laptop

An IT administrator at a Claude Enterprise organization deploys Claude Code managed settings to one laptop and wants two answers: whether the settings loaded, and whether the HIPAA configuration, an organization setting, reached the session.

**Did the managed settings load?** She runs `claude`, signs in with a Claude Enterprise account, and enters `/status`. The `Setting sources` line lists `Enterprise managed settings` followed by `(file)`, the source in parentheses. The `Allowed providers` line reads `Anthropic API (managed allowedProviders)`. Both match what a successful deployment shows.

**Whose retention value wins?** The laptop's developer had raised `cleanupPeriodDays` in his own settings, which is possible because the HIPAA configuration doesn't cap it. Her managed settings include:

```json
"cleanupPeriodDays": 30
```

Claude Code therefore ignores his value. The key should equal the number of days that the organization's records policy lets a computer keep session data, so all computers delete old session data after the same number of days.

**Is the HIPAA configuration active?** The `Organization configuration` line doesn't list `HIPAA`, so she works through the three causes in order.

1. The account and connection are correct. `Organization` shows her organization, and neither `API provider` nor `Anthropic base URL` appears.
2. An `Organization policy` line in `/status` gives the cause of a blocked policy fetch. She quits and runs `claude doctor`, where the same line says why the policy didn't load. She allows `api.anthropic.com` through the proxy and restarts Claude Code.
3. `HIPAA` now appears. Had it stayed missing, her last step would have been to ask the Primary Owner whether the configuration had been applied.